**Preparing for a first EFS conversation with Anthropic**

Access to Enterprise Frontier Safeguards (EFS), a beta feature on Google Cloud's Agent Platform, begins with your Anthropic account team, or with the Anthropic sales team if you have none. They supply access and the setup guide. Use this worksheet before you get in touch.

**Check before contacting anyone**
- Whether your company has a Business Associate Agreement (BAA) with Anthropic. If it does, EFS is not currently available for your organization on this platform.
- Whether any intended traffic includes protected health information (PHI). Such traffic must not use EFS, and a BAA with your cloud provider doesn't change that.

**Say first**
- Whether data retention or data sharing is turned on for any Claude model in your projects.

**Take stock of**
- Your Claude Console organization. Setting keys and buckets through the data controls API (beta) needs one that isn't managed through a cloud provider.
- Every Google Cloud project that sends requests or holds a key or bucket. You have to prove ownership of each one, and you also need Anthropic's approval to set keys and buckets. The setup guide covers how to satisfy these requirements.
- The endpoints and models that you call. Compare them with the setup guide once you have it, since EFS covers only what the guide lists. Batch prediction is outside EFS coverage.

**Ask about**
- Storage, keys, Transcripts and Safety Cases. Anthropic's other EFS pages are written for the Claude Console, so the account team is where Agent Platform customers get these details.